**Forum reply: "Which tool do I add so my agent can delegate?" (Claude Managed Agents, beta, Python SDK)**

> *I want my planning agent to pass tasks to a researcher agent. I tried adding a multiagent entry to `tools` and started drafting my own delegation tool. What am I missing?*

Neither step is needed. In Claude Managed Agents, `multiagent` is a parameter of `agents.create()` and `agents.update()` in its own right, a sibling of `name`, `model`, `system` and `tools`. It does not belong in the `tools[]` array.

```python
planner = client.beta.agents.create(
    name="Planner",
    model="claude-opus-5-6",
    system="Hand source research to the researcher. For hundreds of documents, start a workflow run.",
    tools=[{"type": "agent_toolset_20260401"}],
    multiagent={
        "type": "multiagent_20261001",
        "subagents": {"type": "enabled", "predefined_agents": [researcher.id]},
        "workflows": {"type": "enabled"},
    },
)
```

This makes the planner a coordinator, and its thread (the agent's own event stream and conversation history) receives two delegation tools from the platform. `list_agents` shows the roster, and `send_to_agent` gives a roster member a task or a message. Your draft tool can be dropped.

The block divides its jobs among three members:

- `subagents` carries the roster of agents available for delegation.
- `workflows` controls dynamic workflow runs, which suit work with many pieces.
- `advisor` holds an advisor, a model the agent consults mid-turn, written as `{"type": "enabled", "model": ...}`.

If you add an advisor later, put it in `advisor`. It is never an entry in `predefined_agents`.

One platform exception applies: on Amazon Bedrock, `multiagent` takes only `{"type": "coordinator", "agents": [...]}`, and advisor models are not available.